At a board-game publisher, one team owns the encryption keys in AWS KMS and another is building a rules-answering assistant. The assistant's developer has the Anthropic-related IAM actions and both STS actions, and she wants the workspace's data encrypted with the company's own key.

On Claude Platform on AWS, that means attaching a customer-managed key to the Enterprise Frontier Safeguards (EFS, in beta) workspace. To attach it, her IAM principal also needs the KMS permissions for that key, in addition to the `aws-external-anthropic` actions, `sts:GetWebIdentityToken` and `sts:TagGetWebIdentityToken`.

The key must be created in the workspace's region and registered with Anthropic under **Encryption keys**. She then selects it under **Encryption key** on the workspace's Data retention page. Attaching a key is permanent and turns off some features. It is also optional: without one, the workspace uses an Anthropic-managed key.